On Monday morning, a data analyst updates Claude Code and finds that one of her MCP servers, which supplies tools to her sessions, no longer connects. It worked on Friday and she has not touched its configuration.

If the update brought her to Claude Code 2.1.287, one change in that release is worth checking. It added URL prompts from MCP servers on the 2025-11-25 protocol, which let a server present the user with a URL, for example to sign in. The changelog pairs this addition with a fix: if a server no longer connects after this update, add the following to that server's MCP config entry.

```
"bareElicitationCapability": true
```

The setting goes in the config entry of the affected server, so she edits the entry for the one that stopped connecting.